`claudeMdExcludes` tells Claude Code to skip particular `CLAUDE.md` files when it loads memory. It is an array of strings, each a glob pattern or an absolute path, and the patterns match against absolute file paths. Any settings file can hold it. Unset, Claude Code loads every CLAUDE.md it finds. A large monorepo is a good fit, since other teams' files may be irrelevant to your work.

```json
{
  "claudeMdExcludes": ["**/vendor/**/CLAUDE.md"]
}
```

Exclusions cover user, project and local memory files only. Managed policy CLAUDE.md files can't be excluded.